Setting up multiagent orchestration for a Claude Managed Agents agent on Amazon Bedrock (beta) means configuring a coordinator. The configuration has one form going in and another coming back. A request supplies it as `BetaManagedAgentsBedrockMultiagentCoordinatorParams`. The API then shows the resolved version on the agent, and that returned form has the type `BetaManagedAgentsBedrockMultiagentCoordinator`.